**Measuring the extra words**

Between calls, a customer support lead asks an AI model quick questions and keeps receiving several paragraphs. He suspects that most of the text is unnecessary but has no way of showing it to his team.

The verbosity test in Claude Academy's course on AI capabilities and limitations gives him a measurement. Verbosity, a default toward long answers, is one of the fingerprints that fine-tuning leaves on every AI model. He chooses a question related to his work that has a one-sentence answer, asks it, and notes how much text comes back. Then he asks the same question again with this line added:

```
Answer in one sentence.
```

Comparing the lengths of the two replies completes the test. The gap between them is the verbosity default at work.